For a Compliance API 404 Not Found, the retry answer is "usually no." Read the message first. When it names a resource, that resource was usually deleted or never existed, and the right step is to remove it from the processing queue. The word "usually" matters here, because some 404 responses mean something else and a client should not treat every 404 as proof of deletion.